Ten refused tool calls in ten turns add nothing to the iteration count of a Ruby agent on the Claude API's beta tool runner, if the refusals were take-overs. The functions never ran, which was the goal, but `max_iterations` did not see those turns, so only a counter in your code can cap them. The take-over in question is `feed_messages`, used within `each_message` to supply the assistant turn and a `tool_result` for every call:

```ruby
runner.feed_messages({ role: "assistant", content: message.content }, { role: "user", content: tool_results })
```